A security review of agents running on Claude Models on Google Cloud (Anthropic managed) should note when permissions are tested. The test occurs once, as a session or a deployment is created, and is not repeated during execution. Taking access away from an identity therefore leaves its sessions and deployments going, and they have to be stopped directly. Reviewers can also leave MCP tunnels out of the design, as the platform doesn't offer them. These points concern Managed Agents, which otherwise works there through the platform's beta SDK client.